**Annotated ticket: adding streaming to a Claude API chat client that uses server-side fallback**

*Ticket text.* "Switch the chat client to streaming. No other behavior changes."

*Context.* The client holds multi-turn conversations with the Claude API. It uses server-side fallback, set through the `fallbacks` field, so that another model can take over a refused request. The triage engineer added three annotations.

**Annotation 1: the response after a fallback.** What a response holds after a fallback is documented with streaming and without streaming. The current parser was written for the non-streaming case, so it must be checked against the streaming one. The conversation also continues afterward, which makes what to send back on the next turn part of this ticket. The code that builds the following request needs a test that starts from a streamed fallback.

**Annotation 2: the refusal itself.** A refusal, the response to a refused request, is described by its fields and by when it arrives. The timing deserves a fresh reading now that the client displays output as it streams. The user-facing message keys on the refusal category, whose values each cover a defined scope, so the new path has to read the category too.

**Annotation 3: fallback credit.** One code path retries after a refusal and redeems fallback credit with the refusal's credit token. Conditions govern when a token is present and what the retry must match, and the handling is specified per mode and per platform. The implementer should confirm these for the mode and platform that this client uses.

*Outcome.* The ticket was split into three subtasks, one per annotation.